**Claude made me a lovely map of my single-cell data, but I can't tell how big each cluster is or whether my favorite gene is switched on anywhere. Do I have to rerun the analysis myself?**

No, the single-cell map in Claude Science answers both questions inside the viewer on a computer. Select a cell type's name and you will see how many cells it has and which genes mark it.

For your gene, select **Gene** and search for it. The map then shows where that gene is active across the cells. Not every gene is necessarily included, so if your search finds nothing, ask Claude in the chat to add that gene to the map.